**Q: Which tools does Claude Code use for its task list? Are they always there?**

Four built-in tools handle task tracking in Claude Code:

- `TaskCreate` adds a new task to the task list.
- `TaskGet` retrieves the details of one specific task.
- `TaskList` shows every task along with its current status.
- `TaskUpdate` changes a task's status, dependencies, or details, and it also deletes tasks.

They are not always present. Claude Code provides these four by default only on certain models. On other models you have to opt in before Claude gets them. If a session seems to have no task-tracking tools, the model you are running may be one that requires the opt-in.